`restock`, the reordering skill in Anthropic's Small Business plugin, runs on any of three inputs: Shopify, Square, or an uploaded CSV of sales and stock. Its description names further tools that deepen what it does, which are QuickBooks, Gmail or M365, Calendar, and NetSuite. Those extra connections add to the skill, while the three base inputs are what it runs on.